# Handover checklist for operators of a self-hosted Claude Managed Agents server

Use this list when you take over a self-hosted Claude Managed Agents server. Each item names a behavior that differs from the hosted service and what to verify.

- [ ] **Who can get in?** If single sign-on is set up, tokens from your OpenID Connect identity provider are accepted and roles follow groups. The server API key remains valid alongside it. Single sign-on is optional and isn't offered on the hosted service.
- [ ] **Are dynamic workflows on?** Unless someone turned this beta feature off, they are. They run agents' scripts inside your server, so confirm that keeping them was a decision.
- [ ] **Do any sessions use async tools?** An agent on your server calls each async tool directly and doesn't write a script for it. If model calls go through a model gateway or Amazon Bedrock in AWS GovCloud, sessions should be created without async tools.
- [ ] **Are there scheduled deployments?** Runs can be late or skipped, and extra limits apply to what a scheduled deployment can use. Review each one against those limits.
- [ ] **Were archived credentials really removed?** The hosted service purges secrets on archive. On your server with a secret manager, an archive or delete request reports success even if deletion there failed. Search the server's log for failed removals by credential ID and delete those secrets yourself.
- [ ] **Can deleted secrets come back?** With AWS Secrets Manager or Azure Key Vault they can, until the recovery period ends.